Anyone tracing where default values for MCP elicitation form fields were designed will end up at a Standards Track proposal written by Tapan Chugh and dated 2025-07-22. That Model Context Protocol proposal is SEP-1034, "Support default values for all primitive types in elicitation schemas", which has reached Final status. It records what was accepted at the time and is not updated as the protocol evolves. An implementer who needs binding requirements for elicitation (tools asking users for information on demand) should rely on the current MCP specification and its changelog.